**Parallel sessions and subagents in Claude Code**

Claude Code gives one engineer two ways to spread work out, and the two are easy to confuse.

The first is the parallel session. A parallel session is an additional, complete instance of Claude Code that works on a different task inside its own Git worktree. Every session keeps its own conversation and its own context window. With several running, a single person can push several streams of work forward at the same time. Claude can send a message from one session to another, which is useful when a change in one affects the work in the other. That message holds only the text Claude writes. The conversation history stays behind, and so do the files.

The second is the subagent. A subagent lives inside one session and acts as a scoped helper, with a context window of its own and limits on the tools it may use. It fits jobs that come up again across many tasks. Checking that the app runs as expected is a typical case.

The two mechanisms answer separate needs. Parallel sessions increase how many tasks an engineer has in flight. Subagents keep each of those sessions concentrated on its assigned task.

Together they alter the working day. Traditionally an engineer handles one task at a time and spends a significant share of the day or week on builds, tests and reviews. Switching tasks during a wait is possible, but the context switch is tiring enough that few people do it. With several Claude Code sessions open, the engineer steers and reviews all of them. The role moves toward orchestration and, eventually, toward building and monitoring loops.